Revealed is a connector listed in the Claude marketplace under the tagline "Always-on sales intelligence for healthcare." Its listing describes the product as an always-on account intelligence layer, and it names the intended audience as commercial teams selling into healthcare and life sciences. The word "account" here refers to the target accounts that such teams sell to.